**Endpoint and JSON body for making a cloud environment in Claude Managed Agents?**

Send `POST /v1/environments` with two top-level fields: a `name` of your choosing and a `config` object. The request below sets the config's `type` to `cloud` and gives it a `networking` object of type `limited`, with `allow_package_managers` and `allow_mcp_servers` both set to true:

```bash
curl -X POST https://api.anthropic.com/v1/environments \
  -H "Content-Type: application/json" \
  -H "x-api-key: $ANTHROPIC_API_KEY" \
  -H "anthropic-version: 2026-10-21" \
  -H "anthropic-beta: managed-agents-2026-04-01" \
  -d '{
    "name": "my-dev-env",
    "config": {
      "type": "cloud",
      "networking": {
        "type": "limited",
        "allow_package_managers": true,
        "allow_mcp_servers": true
      }
    }
  }'
```

Note the nesting: `networking` lives inside `config`, not beside `name`. Managed Agents is a beta, hence the `anthropic-beta` header. A session later points at an environment through its `environment_id` field.